**Should every engineer get `AssumeConsole` by default? It looks like a harmless login permission.**

Hand it out selectively. On Claude Platform on AWS, `aws-external-anthropic:AssumeConsole` authorizes signing in to the Claude Console from the Claude Platform on AWS service page in the AWS Console, through the AWS Console federation flow. The session it opens covers the whole organization. You can't narrow it to one workspace, because the action has no route and binds to no workspace ARN, which is why the statement uses a wildcard resource:

```json
{
  "Effect": "Allow",
  "Action": "aws-external-anthropic:AssumeConsole",
  "Resource": "*"
}
```

Attach that statement only to principals who may see and act on the entire organization.